A newly hired engineering manager at a logistics company noticed that every incident began with the same argument: what the team's top level means, who gets to call it, and how often to post updates. She wanted those answers written down once, where Claude could find them later.

Anthropic's claude-tag-oncall plugin for Claude Tag handles this during setup. Its `oncall-init` skill, run in the team's monitoring channel, captures four things: the team's own severity levels, what each level means for that team, who declares an incident, and how often status updates go out. They are stored in that team's section of the oncall memory, which lives in the workspace's shared notes that Claude Tag rereads at the start of every conversation. Because every channel reuses that one memory, a new incident channel starts with the team's context.